Step 8 of the `/review-contract` skill is named CLM Routing, where CLM stands for Contract Lifecycle Management. The skill belongs to Anthropic's Legal Productivity Plugin for in-house legal teams, kept in the GitHub repository anthropics/knowledge-work-plugins. This step is conditional: it applies only when a Contract Lifecycle Management system is connected via MCP. The skill's instruction for the other case is short: "If no CLM is connected, skip this step."